`TASK_SPECIFIC_INSTRUCTIONS` leaves out one prompt constant from Anthropic's Acme Insurance chatbot, a Python example for the Claude API. The omitted constant is `IDENTITY`, the system prompt that gives Claude its role as an assistant named Eva. Only three kinds of content are joined: static context about the company and its products, example conversations, and guardrails.

```python
TASK_SPECIFIC_INSTRUCTIONS = " ".join(
    [
        STATIC_GREETINGS_AND_GENERAL,
        STATIC_CAR_INSURANCE,
        STATIC_ELECTRIC_CAR_INSURANCE,
        EXAMPLES,
        ADDITIONAL_GUARDRAILS,
    ]
)
```